**Paging through Compliance API activities with `before_id`. When do I stop, and what do I save for the next run?**

Stop at the first response where `has_more` is `false`. The Activity Feed lists activities newest first, and walking pages forward by `before_id` moves you toward the present. While `has_more` is `true`, keep requesting pages. Once it comes back `false`, you have caught up to real time.

The value to save is `first_id` from that final response. It becomes your new cursor, meaning the position your next incremental read starts from. On the next run, begin from that saved cursor and repeat the loop until `has_more` is `false` again.